How much can Anthropic see after the Verification Portal's setup for linking a cloud account? In an Azure subscription, it can view settings, resources, and some data, logs included, by way of the Reader role. In a Google Cloud project, it can read the IAM policy and basic project details, with no write access. In an AWS account, it gets a role that can do nothing except read its own definition, and that role is named `AnthropicVerification`.